When another agent reports that a piece of work is complete and Claude has to verify that report, the claim can be measured against four things: the approved XMemo plan, the saved checkpoint, the decisions, and the current evidence. Auditing implementation or project progress in this way is the job of `audit-progress`, one of the skills included in the XMemo memory plugin for Claude.